**Which customers can be left alone after the billing identity changes?**

Customers whom the back end bills purely with its service account's credential, never with their own tokens, require no action. Those whose access tokens the back end uses have to link again. For either group, the back end first needs to authenticate as the replacement account, which must belong to the app's default workspace. These rules apply in Linked billing (beta) when an app's operator service account has been changed to another one. Archiving that account is a separate case with its own recovery.